**Instructions change monthly, the price list changes daily. One cache marker or several?**

*Experienced with the Claude Messages API, but so far I've only used the top-level `cache_control` field.*

This is the case for explicit breakpoints. Placing `cache_control` directly on individual content blocks separates the prompt into different cacheable prefix sections, which is what you want when sections change at different frequencies. Mark the end of the instructions, then the end of the price list that follows them. Keep those markers in the same locations on every call, and check their placement first if caching misbehaves.

The top-level field you already use is automatic caching. It applies the breakpoint to the last cacheable block and moves it forward as messages accumulate, so it remains the place to start for multi-turn conversations.